**How Claude decides that a custom skill applies**

Before following any of a custom skill's instructions, Claude has to judge whether the skill fits the task. It makes that call from a short piece of text stating what the skill is for. That text is the `description` field, which sits beside `name` in the frontmatter between the `---` lines that open `SKILL.md`. When the skill applies, Claude goes on to follow the body beneath.

```markdown
---
name: brand-guidelines
description: Apply Acme Corp brand guidelines to presentations and documents, including official colors, fonts, and logo usage.
---
```